A museum collections assistant can fetch object records by ID. Its developer has been pasting fetched data into an ordinary chat message that begins "Here is what I found," with nothing tying the data to the request that asked for it.

The Claude Messages API has a block for this. Each `"tool_use"` block in a response gets one `"tool_result"` block, whose `tool_use_id` is the call's `id`. The Python SDK types these as `ToolResultBlockParam`, and they travel together in one user message:

```python
results: list[ToolResultBlockParam] = [
    {
        "type": "tool_result",
        "tool_use_id": block.id,
        "content": RECORDS.get(str(block.input["id"]), "Not found"),
    }
    for block in response.content
    if block.type == "tool_use"
]
messages.append({"role": "user", "content": results})
```

`RECORDS` is a dictionary standing in for the collection database, and unknown IDs return "Not found". Claude's whole response is appended as the assistant message before this step.